With five days left in the month, a backend developer at an insurance company finds that Claude Code has stopped working for him. His manager searches for a way to top up a balance and finds nothing to top up.

Their company has a sales-assisted Claude Enterprise plan. That plan type has no credit balance: usage is metered and added to a monthly invoice. What stopped the developer is a spend limit, a ceiling on spending set for the organization or for an individual. There are two ways forward. An Owner, a Primary Owner, or someone with a custom role whose Billing permission is set to "Can manage" can raise the limit in Organization settings > Usage. Otherwise usage resumes at the start of the next billing period. Questions about it go to the company's account manager.